**`workflow_run.created`**

`workflow_run.created` is the Claude Managed Agents (beta) event sent when the agent starts a workflow run, the execution of a program it wrote to run many agents. It includes `workflow_run_id`, the run's `name` and `description`, and `phases`, the stages that the workflow declares. Each phase has an `id`, a `name`, and a `description`:

```json
{
  "id": "wrph_01Kd3a1f3",
  "name": "Read the contracts",
  "description": "Reads each contract for the clause."
}
```

On this event, track the run as open, show its `name`, and show progress against `phases`.